A product manager at an online furniture retailer is planning a shopping assistant that will talk with customers all day, plus a back-office system in which many helper agents work under a coordinating one. Anthropic's guidance of July 24, 2026 on choosing a Claude model points to Sonnet for both. Anthropic described Sonnet as its versatile model class for everyday tasks, providing a balance of performance, cost and speed for the widest set of general-purpose use cases. Those uses include high-volume sub-agents in multi-agent orchestration setups, which fits the back-office plan. On latency needs, Anthropic said Sonnet is often the best choice when a model is involved in high-frequency customer-facing workloads, which fits the shopping assistant.